**Get a new record (Linked billing domain proof)**

**Get a new record** is the Claude Console button that replaces an expired DNS record used to prove the domain of a Linked billing app, a Claude Platform OAuth beta feature. Each record works for 30 days, counted from when the Console first displays it. When clicking **Check** reports that the record has expired, click **Get a new record** and add the replacement where the domain's DNS is managed.